**Break-even arithmetic for prompt caching on Claude Haiku 4.5**

Prompt caching is billed in two parts: a cache write stores a piece of prompt, and a cache read reuses it. Take a tutoring app that sends the same 20,000-token course outline to Claude Haiku 4.5 with every student question. How many questions does it take for caching to pay?

Prices are per million tokens (MTok).

| Operation on Claude Haiku 4.5 | Rate | Cost for 20,000 tokens |
| :-- | :-- | :-- |
| Plain input | $1 | $0.020 |
| 5-minute cache write | $1.25 | $0.025 |
| 1-hour cache write | $2 | $0.040 |
| Cache read | $0.10 | $0.002 |

Assume one write, with every later question reading from the cache.

- **5-minute write:** two questions cost $0.027, against $0.040 uncached. The second question already pays for the write.
- **1-hour write:** two questions cost $0.042, slightly above $0.040. Three cost $0.044 against $0.060.

Answers are billed at $5 / MTok of output in each case.

The read price here is 10% of base input, and that ratio cannot be copied to every model. Claude Opus 5.6, Claude Opus 5.5, Claude Sonnet 5.6 and Claude Sonnet 5.5 use 5%. Claude Fable 5.2, Claude Mythos 5.2, Claude Fable 5.1 and Claude Mythos 5.1 use 2.5%.

Base prices change as well. Input / output runs $2 / $10 on Claude Sonnet 5.6, $4 / $20 on Claude Opus 5.6, $8 / $40 on Claude Fable 5.2, and from $0.10 / $0.50 on Claude Haiku 5.5. Reading the same outline on Claude Opus 5.6 costs 5% of $4, or $0.20 / MTok, which comes to $0.004.